**Is "newest result wins" a safe dedupe rule?**

*I'm writing a normalizer for `each tool_use must have a single result` in Claude Messages API requests with async tools. Plan: always keep the newer of the two results.*

That rule is wrong in several cases. The error means two results for one call have no response from Claude between them, and the fix depends on the older result:

- **Older is final:** drop the newer one, since a call accepts nothing after its final result.
- **Older is a progress update:** replace both with one block holding both outputs and the newer result's `status`.
- **Older is the call's first running result:** keep only the newer one if it's final. If it's running too, remove it and send its output after Claude's next response.